Effort levels such as `low`, `medium` and `high` set a tradeoff on the Claude API: going lower is faster and cheaper but can reduce quality. On long coding tasks in Anthropic's tests, `medium` cost about 30% to 52% less than `high`, and `low` cost about two thirds less. Scores were up to 34 points lower, depending on the task and the model. On one research agent the drop was 3.3 points.